Fallback credit concerns the bill for retrying a refused request on another Claude model. Refusals of this kind come from safety classifiers, which some models have. With the credit, the retry is charged as if the conversation had been running on the other model from the start. The effect is that the prompt-cache write, the charge for storing a prompt prefix for reuse, is not paid twice.